A factory maintenance assistant summarizes technician notes with Claude Sonnet 4.6. The team wants every request to go to one particular Google Cloud location, `europe-west1`, and a setting that covers a whole continent is broader than they want.

A regional endpoint on Claude Models on Google Cloud (Google managed) does this: requests go only to the region named. It is the type intended for single-region data residency or strict compliance mandates. The region value is the region's own name, such as `"us-east5"` or `"europe-west1"`, and the developer passes it when creating the Python SDK client:

```python
from anthropic import AnthropicVertex

client = AnthropicVertex(project_id="MY_PROJECT_ID", region="europe-west1")
```

For cURL, the host follows the pattern `{region}-aiplatform.googleapis.com`, here `europe-west1-aiplatform.googleapis.com`. Regional endpoints serve only Claude Sonnet 4.6 and earlier models. Model lineups also differ by region, so the developer confirms availability by searching "Claude" in Model Garden.